**Which exit code to pair with JSON output in a Claude Code hook**

A developer who wants a Claude Code hook to steer behavior through structured JSON fields should print the object to stdout and end the script with exit code 0. That code tells Claude Code the run succeeded, so it applies the printed fields. If the fields contain a block or a denial, the action stops, and otherwise the tool call or prompt continues. One exception to this success behavior concerns hooks that launch a process in the background.